**Q: I've sat through plenty of AI courses that were all theory. Would I finish the Claude Academy scientists course with anything I can keep using?**

Yes. In AI Fluency for Scientists (beta), most lessons are hands-on exercises in Claude, and you build three things along the way:

- **A workspace** where Claude already knows your research, so you stop explaining it each time.
- **An agent** that finds the new papers in your field and reports to you every week.
- **A five-task benchmark** that shows whether a new model is better at your own work.

All three are tied to your own research and field. The course has 40 lessons, takes about 3 hours, and is intended for working scientists in the life sciences.